**Q: Which workflow does PyPI trust for `claude-agent-sdk`, and what if we rename it?**

The `claude-agent-sdk` project on PyPI uses trusted publishing and trusts `build-and-publish.yml`, the reusable workflow whose `publish` job does the upload, in the `production` environment. PyPI checks the workflow that runs the upload job, not the workflow that called it. For that reason the two callers in claude-agent-sdk-python, `publish.yml` for manual releases and `auto-release.yml` for automatic ones, need no entry of their own. Three kinds of change require a matching change on PyPI: renaming `build-and-publish.yml`, moving the upload to another workflow, or moving the upload out of the `production` environment.